**Troubleshooting: tool settings in Claude Managed Agents**

These entries apply to raw HTTP requests against the Claude Managed Agents beta (`anthropic-beta: managed-agents-2026-04-01`), for agents that use the built-in toolset, the `tools` entry with `"type": "agent_toolset_20260401"`.

**Symptom: web search was disabled, yet the agent can still fetch pages.**
With tools enabled by default, disabling `web_search` leaves `web_fetch` on, since each is its own tool with its own setting. Closing off both requires a pair of objects in `configs`, the array of per-tool settings:

```json
"configs": [
  { "name": "web_fetch", "enabled": false },
  { "name": "web_search", "enabled": false }
]
```

**Symptom: the agent has `bash` and should not.**
Look in the same array. Any one tool is switched off by an object carrying its `name` and `"enabled": false`. For this case, add `{ "name": "bash", "enabled": false }`.

**Symptom: a tool call is waiting and nothing progresses.**
Check whether the toolset's `default_config`, the object of defaults, contains this setting:

```json
"default_config": { "permission_policy": { "type": "auto" } }
```

Under the `auto` permission policy, a call can pause until the developer approves it. The pause is part of how the policy works. Answer the paused call deliberately: send `deny` when the run is unattended, and never reply `allow` to every paused call.

**Symptom: it is unclear which request holds the tool settings.**
Inspect the agent creation request. The `tools` array is a top-level field of `POST https://api.anthropic.com/v1/agents`, a sibling of `name` and `model`. A session can override it for that session alone through the `agent_with_overrides` form of `agent`.